**Q: I'm new to Claude and a colleague told me to try the tool built for advisors. Where do I go to get it?**

Open Cowork and look in its plugin browser. That is where Anthropic says to find Claude for Financial Advisors, which is the name to look for. It appears there because it is a plugin: a bundle of advisor skills and new connectors to portfolio platforms, CRMs, and planning tools. The skills in the bundle cover work such as meeting prep, portfolio rebalance reviews, and post-meeting follow-up. Anthropic has announced the plugin as available, and Cowork's plugin browser is the location it gives.